**Q: Need to crop figures out of PDF reports using positions from Claude. Upload the PDF, or something else?**

Send page images that you render yourself. When a PDF goes to the Claude API, its pages are rasterized (turned into pixels) server-side at sizes you don't control, so the coordinates Claude returns can't be reliably mapped back to the page. Rendering each page on your side gives you known dimensions. Keep each render within the model's limits, 2576 px and 4784 visual tokens on Claude 4.7 and later or 1568 px and 1568 tokens on other models, and ask for absolute pixel coordinates. They then match your render directly, and you can crop from it.